**Q: What's the biggest course on Claude Academy? I'm a backend developer and want something substantial on the API.**

By listed duration, the longest is "Building with the Claude API" at 9 hr. It contains 67 lessons and 8 quizzes, and it offers a completion badge. You'll find it in the "Build with the API" group of the Claude Academy catalog. For comparison, the next longest courses are in the same group: "Claude on Google Cloud" at 8.5 hr and "Claude with Amazon Bedrock" at 8 hr. Claude Platform 101, under "Start your journey", is far shorter at 13 lessons and 1.5 hr if you want a smaller commitment first.